Every evening, a community theater's scheduling tool sends Claude a few thousand volunteer questions in one bulk job, each with the full season handbook attached. The budget is fine. What the developer wants is for the job to wrap up earlier, before the nightly digest goes out.

Prompt caching is worth adding even when money is not the concern. The Message Batches API supports it, and it can potentially reduce processing time for batch requests as well as their cost. The developer marks the handbook's text block with `"cache_control": {"type": "ephemeral"}` and repeats that block identically in every request, so that requests can reuse it.

A faster finish is possible but not promised. Cache hits in a batch are best-effort, since requests are handled asynchronously and concurrently. The digest should still wait until the batch's `processing_status` reads `ended`.